A team running Claude through Microsoft Foundry, Claude Platform on AWS, or Amazon Bedrock (bedrock-runtime included) can make responses follow a plain JSON schema, and so can a team on the Claude API directly. The same holds for Claude Models on Google Cloud in both the Google managed and Anthropic managed forms. On all of these, structured outputs with a raw JSON schema are stable.